**`ANTHROPIC_BEDROCK_BASE_URL` in Claude Code 2.0.71**

`ANTHROPIC_BEDROCK_BASE_URL` is an environment variable that applies to Claude Code setups on Bedrock. Version 2.0.71, released December 16, 2025, extended where the variable took effect: Claude Code began respecting it for two operations, token counting and inference profile listing. The change was specific to Bedrock.